# Document skills in the Claude Small Business plugin

A plugin bundles skills, which are instructions for specific tasks, together with the connectors those skills read from. The Claude Small Business plugin, offered on Pro, Max, Ultra, Team and Enterprise plans through Claude on the web or the desktop app, includes several skills built around business paperwork. They differ in how much they depend on connected tools.

Two of them need no connector at all. The first, `contract-review`, reads a contract and produces three things: a summary in plain English, a list of red flags and a marked-up redline. Docusign and Gmail can be added but are optional. The second, `job-post-builder`, also delivers three pieces: the job post, a structured interview guide with a scoring rubric, and an offer letter template. Its optional tools are Docusign, Gmail and Google Drive.

Hiring continues with a separate skill once applications arrive. The `hiring-screener` skill ranks applicants against the job's requirements, drafts replies and schedules interviews. Its listed tools are Docusign, Gmail, Google Calendar, Google Drive, Gusto, Microsoft 365 and Trello.

On the selling side, `proposal-builder` starts from loose material. Given notes, photos or an RFP (a request for proposal), it produces a priced proposal. It can also send that proposal for signature, and it does so once the user approves.

An owner who has connected nothing yet can therefore begin with `contract-review` or `job-post-builder` and still receive the full set of documents that each one writes.